**Iterating on a Claude skill**

"Iterate based on usage" is a step in Anthropic's guide to creating Skills, the custom instructions for Claude written in a SKILL.md file. The author monitors how the skill performs in real-world use and then adjusts it. If triggering is inconsistent, the description should be refined. If outputs vary unexpectedly, the instructions should be clarified. The guide adds that, as with prompts, the best skills evolve through practical application.